Switching a Claude Managed Agents kickoff from a plain message to a rubric-graded outcome changes the event dict and leaves the Python call alone. You swap the `user.message` dict for one whose `type` is `user.define_outcome`, rather than sending the two together. Either way, the dict goes inside the `events` list of `client.beta.sessions.events.send`, along with the session's ID:

```python
client.beta.sessions.events.send(
    session_id=session.id,
    events=[
        {
            "type": "user.define_outcome",
            "description": "Write a competitor-pricing report as report.md",
            "rubric": {"type": "text", "content": "- Every claim cites a source URL"},
        }
    ],
)
```